# Design note: what `MCPClient` holds and why

The Python chatbot in the Model Context Protocol (MCP) tutorial "Build an MCP client" (docs version 2026-07-28) keeps its connection and its conversation in one class, `MCPClient`. The class draws on two MCP packages. From `mcp` come `Client`, `MCPError`, and `StdioServerParameters`. From `mcp_types`, which contains the protocol's types and arrives with any install of `mcp`, come `CallToolResult`, `EmbeddedResource`, `ImageContent`, `Implementation`, `TextContent`, and `TextResourceContents`.

```python
class MCPClient:
    def __init__(self):
        self.client: Client | None = None
        self.exit_stack = AsyncExitStack()
        self._anthropic: Anthropic | None = None
        self.tools: list[dict] = []
        self.messages: list[dict] = []
```

**One handle on the server.** A single `client` attribute is enough because the Python MCP SDK routes all talk with a server through `Client`. Listing tools and calling a tool are both its methods. The attribute is `None` until a connection is made.

**Who starts the server.** The class describes the server's start command and hands that description over. Given `StdioServerParameters`, `Client` launches the command on its own:

```python
server_params = StdioServerParameters(command=server_command[0], args=server_command[1:])
self.client = await self.exit_stack.enter_async_context(
    Client(
        server_params,
        mode="auto",
        client_info=Implementation(name="mcp-client-python", version="1.0.0"),
    )
)
```

Here `server_command` is a list holding the command and its arguments, and the `AsyncExitStack` keeps the connection open after the connecting method returns.

**Conversation memory.** The `messages` list stores the conversation so that Claude can handle follow-up questions, and `tools` stores the server's tools.

**Deferred Anthropic client.** A property named `anthropic` checks whether `_anthropic` is still `None`. On first use it creates `Anthropic(api_key=os.getenv("ANTHROPIC_API_KEY"))`, and later uses return the same object.